Elena, an office manager, told Claude to reorganize a project folder without checking in with her, then went to lunch. She returned to find the task waiting for permission to delete some old files, and she assumed the setting was broken.

It worked as designed. The **Skip all approvals** mode of Claude Desktop on 3P (20.3155.0 or later) removes most prompts in a task, but Claude still asks before it changes something outside the task. That covers adding another folder to the task, deleting files in a folder, saving a skill, and creating, changing, running, or deleting a scheduled task.

Some websites prompt too: certain sites in the built-in browser and, in Claude in Chrome, sites that Anthropic rates as high-risk. Before Claude Desktop 20.24353.0, Claude can also ask about other sites in Claude in Chrome. No safety classifier reviews the actions that run without a prompt.